# Troubleshooting: an MCP Inspector session does not look or behave as expected

The MCP Inspector tests and debugs Model Context Protocol (MCP) servers through a web client, a CLI client (`--cli`) and a terminal UI (`--tui`).

**Symptom: the tabs differ from what you saw with another server.**
Check the protocol era. The Inspector works in two eras, legacy and modern (2026-07-28), and no tab stays the same from one era to the other. Moving to a different client won't alter the outcome, because the web client, CLI and TUI share one core and negotiate the era identically.

**Symptom: a flag that worked in one client is not available in another.**
The `mcp-inspector` launcher owns only the mode flag (`--web`, `--cli` or `--tui`) and `-h` / `--help`. All other flags belong to a client, and the clients do not all define the same set. To print the CLI's full flag reference, run:

```bash
mcp-inspector --cli --help
```

**Symptom: your settings seem to be ignored.**
Look at each place where configuration comes from. The Inspector treats catalog files and config files as separate things, and `--catalog` and `--config` are separate client flags. Environment variables matter too. For example, `MCP_AUTO_OPEN_ENABLED=false` stops the web client from opening its URL in the browser.

**Symptom: the server needs authorization again partway through a session.**
This is a supported case. The Inspector's authorization support spans the whole OAuth flow, mid-session re-authorization and loopback callbacks included. The three clients use the same OAuth state on disk, so they all see the same stored state.